**`no-new-privileges:true` and the settings beside it**

`no-new-privileges:true`, listed under `security_opt`, disables privilege escalation for a container. In the reference compose file for MCP tunnels on Claude Platform (research preview), `setup`, `cloudflared` and `mcp-proxy` all set it next to a non-root user, a read-only filesystem and dropped Linux capabilities. Their images are pinned by SHA-256 digest. The file is one reference approach, and adapting it to your organization's security requirements is your responsibility.

```yaml
user: "65532:65532"
read_only: true
security_opt:
  - no-new-privileges:true
cap_drop:
  - ALL
```